A mapping keyed on channel ID accepts a matching ID from any organization, which is why the optional `channel_principals` block in the Claude Tag gateway sample should be left commented out, the way the example config ships. The sample's `principals` and `organization_principals` entries are what keep out agent subjects from other organizations. Only a gateway that rejects all such outside subjects qualifies for the box an admin ticks in the Claude Tag **Connect a gateway** dialog, labeled "This gateway checks that each token's subject belongs to your organization".